**Keeping outsiders out when the issuer URL is shared**

With providers like Google or GitHub Actions, strangers can get tokens for your self-hosted Claude Managed Agents server's audience, so only explicitly listed callers should receive a role. Pick a claim via `groups_claim` whose values belong to your callers alone, then write those values as exact, quoted `group` entries. Wildcards (`*`, `?`) are out, which excludes a pattern such as `"eng-*"`. Remove the remaining mappings from `roles`, and leave `default_role` unset.